A meeting-notes product runs on Claude Platform on AWS. Its developer adds a second kind of Claude API call and asks the cloud administrator for access. The administrator replies that she needs exact permission names and will not act on a guess.

On Claude Platform on AWS, each API capability requires specific IAM actions, the named permissions that appear in an IAM policy. A policy written for the product's first capability therefore has to be checked against what the new one requires.

The developer lists the capabilities that the product uses and looks up each one. The reference gives the IAM action names, the resource ARNs that identify what the actions apply to, and policy examples that the administrator can adapt:

```bash
curl https://platform.claude.com/docs/en/api/claude-platform-on-aws-iam-actions.md
```